**The `form_input` action of the browser toolset (Claude Messages API)**

`form_input` is a browser toolset action in the Claude Messages API that sets the value of a form element. The elements it covers are input, textarea, select and checkbox. What to pass as the value depends on the element: a checkbox takes a boolean, and a select takes an option value or option text. This input sets a checkbox identified by the element reference "ref_7":

```json
{
  "target": { "type": "ref", "ref": "ref_7" },
  "value": true
}
```